Four questions about projects can be put to Claude Platform's usage and cost data: how it divides among projects, how it divides among the values of a project tag, what certain named projects account for, and what carries a given tag value. The first two are groupings and the last two are filters. A query built for usage works for cost as well, because both endpoints of the Usage and Cost Analytics API take the same project and project tag parameters. The capability is in beta, under the header `analytics-usage-cost-2026-08-24`.